**Why can't I exclude the built-in roles from Inference hooks?**

*I assumed I could just exempt everyone who's an Admin. The picker doesn't list it.*

It won't. In Claude Enterprise, Inference hooks (which send prompts and tool calls to your AI security server for an allow or deny verdict) can exclude only custom roles that your organization created. The built-in roles aren't offered.

To exempt people, go to **Who is inspected**, turn on **Limit by role**, and choose a custom role in the selector labeled **Select roles to exclude**. Use **Manage roles** to control who holds it. Assigning the role isn't enough, though: a member who has an excluded role is left out only if that member is set to **Custom roles**. The exclusion applies to the user's interactive sessions.